Airbnb Search & Listings is a Desktop Extension in the Claude plugin marketplace, and its page on claude.com lists two tools:

- `airbnb_search`
- `airbnb_listing_details`

The page describes the extension as a whole as searching Airbnb listings with filters such as location, dates, guest count and price range, and as getting detailed information about specific properties.